An admin at a retail chain, Oksana, configured Entra ID sign-in for Claude Code in the Enterprise Admin Console. A developer runs `/status` for her, and there's no cloud sign-in line at all, yet prompts go through.

That is the expected result when the sign-in flow of in-app Workforce Identity or Entra ID sign-in is `broker` and browser sign-in hasn't been allowed in place of the broker. Claude Code then shows no **Google Cloud sign-in** or **Microsoft Foundry sign-in** row, and the developer's own credentials sign model requests. The **Managed settings (remote)** row says `your admin can allow browser sign-in on the admin console's Claude Code page`.

To move developers to in-app sign-in, Oksana turns on **Allow Claude Code to sign in with the browser instead of the Entra broker**. The change reaches developers on Claude Code 2.1.345 or later, and she should tell them first.